**Hardware Buddy pairing with LE Secure Connections bonding**

Hardware Buddy pairing, for a device that requires LE Secure Connections bonding, is triggered by the first GATT access from the Claude desktop app's side of the Bluetooth LE link. That access starts OS pairing, in which the desktop prompts the user for the 6-digit passkey that the device displays. From then on the link is AES-CCM-encrypted. Reconnects reuse the stored LTK, the key kept from bonding, without prompting the user again.